An engineer at a solar installer reran setup on a Helm-deployed Claude Enterprise MCP tunnel to correct its domain. Setup, the component that issues this install's server certificate, passed, but she notices the pods look the same age as before.

The upgrade doesn't always replace the pods, so a manual restart finishes the correction. First she waits until any rollout has ended and this command lists no `Terminating` pod:

```bash
kubectl -n mcp-tunnel get pods -l app.kubernetes.io/component=gateway
```

Then she restarts the deployment:

```bash
kubectl -n mcp-tunnel rollout restart deployment/mcp-tunnel
```

The same order applies after correcting an ID. An install under another name uses it in place of `mcp-tunnel`. She then tests the tunnel with a tool call.

If the tunnel is research preview (**Beta** badge, **Beta token**, or no **Connect tokens** section in claude.ai), these steps need release 3.0.0 or later.